If a self-hosted Claude Managed Agents deployment has three servers and its workflow runs often push close to 128 agents working at the same time, every one of the three should have its own 4 vCPUs and 8 GiB of memory. Those agents are started by scripts that an agent writes through the beta dynamic workflows feature, and 128 is how many one server runs concurrently under the default `scheduler.max_concurrent_turns`. Plan 1 GiB more per server when the Files API is in use. Together, these numbers are the sizing recommendation for busy dynamic workflow servers.